A penetration tester distrusts any finding checked only by the analyst who produced it, and wants to know who double-checks an automated audit. The Claude Security plugin for Claude Code uses a separate reviewer in Stage 1 (Default Attack Surface Reduction) of its attack-surface-analysis skill.

Every proven candidate (default-reachable code that default functionality does not use) and every gate's zero-behavior-change claim goes to a clean agent for adversarial validation. That agent gets the claim and its coordinates, never Claude's trace, notes or reasoning. For a gate, a patch that makes such code unreachable, it also receives the gate patch and `regression.patch`, the regression suite, because the claim cannot be checked without them. A claim about every gate comes with every gate's patch. `regression.patch` is finished before a gate's claim is sent, and if it changes afterwards, the report says what changed.